**The click-location circle in recorded demonstrations**

The colored circle drawn on a recorded screenshot marks the spot where a user clicked while demonstrating a task for Claude computer use. Anthropic's May 13, 2026 article "Best practices for computer and browser use with Claude" gives it two purposes. It helps users verify that the recording captured the right element, and during playback it shows Claude exactly where the action occurred. The article adds a caution: the playback prompt, the message sent to Claude when a saved workflow is triggered, should clarify that the circles are recording artifacts and not part of the live UI.